**Q: I was told that every plugin enabled in a project's `.claude/settings.json` needs a manual install in Claude Code. One of ours works on my machine, and I never installed it. How?**

The install requirement is the default, but it has exceptions. In two cases the plugin loads with no install and nothing for you to run:

1. The plugin is in a seed directory.
2. The plugin is listed by a relative path in a marketplace that you added from a local path. Claude Code loads it at session start.

A relative-path plugin in a git marketplace you've added is different. It can also load without an install, but you have to act, for example by running `/reload-plugins`, which loads it for the current session only.